Pass and fail counts in the check columns, the assets and wallets with the biggest discrepancies, total slippage or gap amount, and repeated involvement of one wallet, asset or platform make up the review applied to TRES Finance reconciliation exports. The reports in that group are Cost Basis Roll Forward, Asset Roll Forward and Ledger Reconciliation. The checklist is defined in tres-report-analyzer, a skill shipped in the TRES Finance plugin for Claude Code.